**My `/goal` didn't get checked after the last turn. A build was still running in the background. Bug?**

That's intended. In Claude Code, `/goal` sets a completion condition that a separate evaluator model checks after each turn, but the check is deferred while background work is in progress. If a subagent or a background shell command, such as your build, is still running when a turn ends, Claude Code skips the evaluation for that turn. The condition is evaluated at the end of the next turn that finishes with no background work running. Once the build is done and a turn ends with nothing left running, you'll get a verdict on the goal.